**Managed sources for gateway sign-in keys**

`forceLoginGatewayUrl`, `gatewayInternalNetworks`, and the `"gateway"` value of `forceLoginMethod` are Claude Code settings involved in signing in to a Claude apps gateway, the service an organization runs for sign-in and inference routing. Claude Code honors them from a managed source on the machine. Four such sources exist for this purpose: the `managed-settings.json` file, the macOS plist, the Windows HKLM registry, and a policy helper.